`plugin install` and its short form `plugin i` are what Claude Code's `claude plugin validate` looks for in a README when deciding whether to print its `Advice` block about a missing install line (v2.1.295 or later). Either the `/plugin` or the `claude plugin` spelling is accepted. The same line must continue with `<plugin>@<marketplace>` or with the plugin's name and `--marketplace <source>`:

```text
/plugin install deploy-helper@acme-tools
/plugin install deploy-helper --marketplace acme/tools
```